`known-systems.md` is a reference file of the `custom-connector` skill in the Claude for Manufacturing plugin, published in the anthropics/claude-plugins-official GitHub repository. It maps the systems that plants commonly run (ERP, MES, historian, quality and PLM software) to numbered tiers on the skill's access ladder, which ranks the ways of reaching a system's data. The file is meant as a head start for the engineer, and it carries a warning to re-verify at build time: the landscape moves quickly, and "a system that was Tier 3 last quarter may be Tier 1 now."